**Pairing session: what a request option can change**

Dana, new to the Anthropic Go SDK, was sharing a screen with Ravi while wiring a Go service to the Claude API.

**Dana:** I have a parameter that no params struct mentions. Do I have to drop the SDK and write the HTTP call by hand?

**Ravi:** No. First tell me where it travels, in the URL or in the JSON body.

**Dana:** Say it's the URL.

**Ravi:** Then add `option.WithQuery()` to the call. That's the request option for an undocumented query-string parameter.

**Dana:** And for the body? I'd like to keep my typed fields.

**Ravi:** You keep them. Fill in the struct as usual and put `option.WithJSONSet()` after it. I'll sketch it with pretend `Foo` types, which aren't part of the library:

```go
params := FooNewParams{ID: "id_xxxx", Data: FooNewParamsData{FirstName: anthropic.String("John")}}
client.Foo.New(context.Background(), params, option.WithJSONSet("data.last_name", "Doe"))
```

The first name goes through the struct, and the last name goes through the option.

**Dana:** One more thing. We want API version `2026-10-21`, and our service is still on a release from before 2.0.0. Which option do I use for that?

**Ravi:** That one is an upgrade. Every request to the Claude API uses an API version, and with this SDK you reach a new one by moving to a new major version. For `2026-10-21`, that means version 2.

**Dana:** So the import lines change?

**Ravi:** Yes, to `github.com/anthropics/anthropic-sdk-go/v2` and its `/v2/option` package. Check the toolchain too, since the library requires Go 1.25 or later.